**My error handling for Claude API key updates branches only on the HTTP status. Is there anything more precise to check?**

Yes. Update API Key (`POST /v1/organizations/api_keys/{api_key_id}`) puts its endpoint-specific error codes in the response body, at `error.details.error_code`. Reading that field matters because a single status covers more than one code: HTTP 400 goes with `org_api_key_limit_exceeded` and `workspace_api_key_limit_exceeded`, while HTTP 403 goes with `api_key_requester_unconfirmed` and `sandbox_egress_restricted`.

Keep a fallback branch as well. Like any other method, this endpoint can also return the Claude API's general HTTP errors, so those four codes do not cover every possible failure.